**`-p <name>` for extra projects in a tunnel's deployment directory**

`-p <name>` targets one particular Docker Compose project while you respond to a compromised Claude Enterprise MCP tunnel. Run `docker compose ls -a` to see whether the deployment directory has other projects. For each one, repeat the log command with `-p <name>` placed before `logs` and write to a separate file:

```bash
(umask 077; docker compose -p <name> logs --timestamps > <file>)
```

After the Owner has archived the tunnel, stop each of those projects:

```bash
docker compose -p <name> down -t 0
```